**Confirming that Claude has switched to usage credits**

To tell whether a paid Claude plan (Pro, Max, or Ultra) has moved from included usage to pay-as-you-go billing, watch the limit notification. The warning about approaching a limit can stay up briefly after that limit is reached. With usage credits turned on and a balance to draw from, the next request is processed on those credits, and at that point the text of the notification becomes "Now using credits." Work continues from there at standard API pricing.